Model prices are the only rates involved in refusals and fallback on Claude Platform. A refusal is a declined request, and fallback retries it on another model; neither has a charge of its own. When a refusal is billed, its cost equals that of any other request on the model that ran it. The retry is a separate charge, calculated at the prices of the model that receives it. This is true on every platform.